**Timeline: when the built-in `sec-default` hooks wake up**

The copy of the `sec-default` mod built into Claude Code does not run all of its hooks from the start. Which ones take part depends on what has happened in the session.

**While it is the only plugin on an event.** For `env.get`, `command.describe`, `tool.describe`, `tool.offer`, `agent.offer`, `agent.report`, `attribution.text`, `prompt.section` and every `vcs` event except `vcs.diff`, it would merely pass the event along. So a `$.env.get` call, and the engine's own raises of the rest, run no chain of hooks, and the engine supplies the answer. `tool.judge` is not even raised where only this copy's hook could run. Behind a rollout flag, a successful `tool.check` skips its chain too, provided only this copy's hook could run and no `user`-tier module is loaded; otherwise each tool call runs that chain.

**When a `user`-tier module loads.** The `user` tier holds the plugins a person installs. Until such a module appears, nine hooks read as absent: `tool.call`, `tool.run`, `agent.call`, `prompt.submit`, `fs.write`, `fs.stat`, `fs.list`, `process.run` and `process.spawn`. Afterwards each of those events runs its chain.

**When a required mod stops.** The copy's first four hooks, on `state.set`, `turn.step`, `tool.run` and `!ui.resolve`, stay absent until the engine has a use for them. Once the engine reports that a mod required by the organization is no longer running, they refuse new work with one message.

**When the stop ends.** The refusal lasts until that mod runs again or ceases to be required. On a person's own machine the copy never hears such a report.